Anthropic's article on Asana's human-agent teams, published September 29, 2026, gives three pieces of advice on agent roles and access. Define the role before creating the agent by writing down its purpose, instructions, and the specific jobs it owns, as one would for a new hire's first quarter. Scope access by deciding which projects and documents it can read, which applications it can access, and which actions it can take. Name users and admins separately, so that many people can work with the agent while a small, named group governs its access and behavior.